An operations lead at a logistics firm already has several Claude agents defined in her workspace. She wants to start a conversation with one of them from an ordinary chat window, without writing a script each time.

The MCP server (TypeScript) × Claude Managed Agents quickstart fits this need. It lives in `managed-agents/mcp-server-typescript` of the anthropics/claude-quickstarts GitHub repository. It is an MCP (Model Context Protocol) server that exposes Managed Agents session primitives as tools, wrapping the Managed Agents Sessions API. Claude Desktop, Claude Code or claude.ai can then start and chat with agents already in the workspace as if they were tools.

The server has nine tools. Eight map 1:1 to Managed Agents endpoints, and the ninth, `wait_for_idle`, is the shim that turns server-sent events (SSE) into request/response.